**Base URL and requests in `getZoomClient`**

`getZoomClient`, the Node.js example in the Zoom Plugin's API Architecture reference, picks its base URL from the parsed OAuth token response, `tokenData`. When `api_url` is present it appends `/v2`; otherwise it uses the global URL. Its `request` method sends a Bearer token and a JSON body, and throws when the response is not OK.

```javascript
const baseUrl = tokenData.api_url
  ? `${tokenData.api_url}/v2`
  : 'https://api.zoom.us/v2';

// inside request(method, path, body = null)
const res = await fetch(`${this.baseUrl}${path}`, {
  method,
  headers: {
    'Authorization': `Bearer ${this.accessToken}`,
    'Content-Type': 'application/json'
  },
  body: body ? JSON.stringify(body) : undefined
});
if (!res.ok) {
  const err = await res.json();
  throw new Error(`Zoom API ${res.status}: ${err.message}`);
}
```